A shipping port's IT team has two scripts that administer the connections for its MCP tunnels, and the scripts call different URLs. Both worked in a late-June 2026 test, which leaves a new team member unsure which one to copy.

The newer address is the one to build on. On June 22, 2026, the management API for MCP tunnels, a research preview, moved off the Admin API and onto the Claude API:

| | Previous | New |
|---|---|---|
| API | Admin API | Claude API |
| Path | `/v1/organizations/tunnels` | `/v1/tunnels` |

Calls to the new path used the `workspace:manage_tunnels` WIF scope and this header:

```
anthropic-beta: mcp-tunnels-2026-06-22
```

The old script kept working because the previous surface remained available during a migration window. The team member copies the `/v1/tunnels` script and schedules the other for conversion.